The 30-minute build is the hands-on part of Anthropic's StockPilot workshop, and it consists of three cycles of observe → diagnose → decide → verify. Participants edit `agents/starter/agent.py`, whose TODO comments are "questions, not instructions". For every tool they choose among keep, code-exec (code execution), skill or delete. The workshop describes its suggested path as just one decomposition and tells participants who see a different one to try it.